A `memory_store` resource, as returned in the `resources` of a Claude Managed Agents session on Amazon Bedrock (beta), represents a memory store attached to that session. Its `id` starts with `sesrsc_` and identifies the resource, while `memory_store_id` (`memstore_...`) identifies the attached store. `instructions` holds per-attachment guidance on how the agent should use the store and is null if unset. `access` is either `read_write` or `read_only`, and it is `read_write` if the request didn't set it.